**Q: Just checking my understanding: when a member has Chat and Cowork unified turned on, their usage moves out of `chat` and `cowork` in Claude's organization analytics?**

You have it right. Chat and Cowork unified means Cowork's features inside claude.ai chat. In the `BetaAnalyticsUsageCostProductFilter` type of the Claude platform's beta organization Analytics API, its value is `chat_cowork_unified`. Chat and Cowork usage by a member who has it turned on is reported under `chat_cowork_unified` instead of `chat` or `cowork`.

One condition applies to filtering: `chat_cowork_unified` is accepted as a filter only where Chat and Cowork unified is available.